# Worked Example: Extracting Text from a Scanned PDF with `ant messages create`

A developer has `scan.pdf` in the current directory and wants its text from `claude-opus-5-6`, using only the Anthropic `ant` CLI in a shell.

```sh
ant messages create --model claude-opus-5-6 --max-tokens 1024 \
  --message '{role: user, content: [
    {type: document, source: {type: base64, media_type: application/pdf, data: "@./scan.pdf"}},
    {type: text, text: "Extract the text from this scanned document."}
  ]}' \
  --transform 'content.#(type=="text").text' -r
```

**Step 1: build the message.** `--message` is a structured flag that accepts relaxed YAML. The user message has two content blocks: a `document` block with a `base64` source of media type `application/pdf`, and a `text` block with the instruction.

**Step 2: load the PDF.** The `data` field holds `"@./scan.pdf"`. Inside a structured flag value, `ant` replaces that reference with the file's contents. A PDF is binary, so the CLI performs the base64 encoding without a separate encoding command. To state the encoding explicitly, use the `@data://` prefix, which forces base64. Its counterpart `@file://` forces text.

**Step 3: print the answer.** `--transform` takes a GJSON path that extracts part of the response. The path `content.#(type=="text").text` picks a content block by its type. Selecting by type matters because the first block in the response can be a thinking block, so a path that assumes the text comes first may point at the wrong block. The `-r` flag (`--raw-output`) prints the string without quotes, ready for the shell.